**Claude Mythos 5.2 pricing**

Claude Mythos 5.2 costs $8 USD per million input tokens and $40 USD per million output tokens. Claude Mythos 5.1 costs $10 USD and $50 USD for the same quantities. Prompt cache reads are $0.20 USD per million tokens on Claude Mythos 5.2, compared with $0.25 USD on Claude Mythos 5.1. Cache read prices differ by model, so these figures apply to these two models and don't serve as a general rate.